**Q: If I set `betas` on `anthropic_beta_vaults`, it replaces the default header, so I have to list `managed-agents-2026-04-01` myself. Correct?**

No. In the Anthropic Terraform provider (`anthropics/anthropic`, in public beta), the `anthropic_beta_vaults` data source, which lists vaults, always sends `managed-agents-2026-04-01` in the `anthropic-beta` header. That holds whether or not you set `betas`.

The optional `betas` argument is a List of String, and it only adds values. The header therefore draws on three places: the fixed `managed-agents-2026-04-01`, whatever is in the provider's own `betas` setting, and whatever is in the data source's `betas`. You can leave the argument out entirely when you have no further values to send.